With no template to hand over and no opinion on fonts, a corporate development analyst asks for a peer comparison workbook and wants to know what the text will look like. The comps-analysis skill in Anthropic's anthropics/financial-services repository, which guides Claude in building comparable company analysis spreadsheets, suggests typography for this case. The font family is Times New Roman, which the skill describes as "professional, readable, industry standard." Data cells are set at 11pt and headers at 12pt. Bold is used for three kinds of text: section headers, company names and statistic labels such as Maximum or Median.

These choices are only suggestions. If the analyst later states a preference for another font or uploads a template file, that preference or template overrides the Times New Roman default and its sizes.